**What do I send to identify the Slack channel when setting it up for Claude Tag? The channel name?**

Send Slack's own identifiers rather than the name. The body of the beta Claude API request `POST /v1/organizations/claude_tag/slack_channels` takes a `slack` object with two strings, each 2 to 32 characters long. `channel_id` is Slack's identifier for the channel and starts with `C` or `G`. `workspace_id` is Slack's identifier for the workspace that the channel is in and starts with `T`.

```json
{
  "slack": {
    "channel_id": "C0456EFGH",
    "workspace_id": "T0123ABCD"
  }
}
```

Your organization must own the workspace that you name.